**Q: Is there a switch for whether Claude Code probes MCP servers for the 2026-07-28 protocol revision?**

Yes, the `MCP_PROTOCOL_NEGOTIATION` environment variable on Claude Code's v2 client runtime. It takes two values:

- `legacy` stops Claude Code from asking Model Context Protocol (MCP) servers about revision 2026-07-28.
- `auto` is for an upgraded stdio server that still connects on the earlier handshake.

```bash
MCP_PROTOCOL_NEGOTIATION=legacy claude
```

Don't set `auto` if your session uses channels, which are MCP servers that push messages into the session, because that value can stop channel messages. In compatibility mode (`MCP_SDK_GENERATION=v1` on v2.1.323 or later), every server uses the earlier handshake whatever value you set.